**Goal: Claude Opus summarizes a document I already sent through the Files API. What does the full PHP request look like?**

Send one user message whose content holds two blocks: a `document` block that references the file's ID, followed by a `text` block carrying the instruction. With the Anthropic PHP SDK and the model `claude-opus-5-6`:

```php
$message = $client->messages->create(
    model: 'claude-opus-5-6',
    maxTokens: 1024,
    messages: [['role' => 'user', 'content' => [
        ['type' => 'document', 'source' => ['type' => 'file', 'fileID' => $file->id]],
        ['type' => 'text', 'text' => 'Summarize this document.'],
    ]]],
);
```

`$file` is the result of your earlier `$client->files->upload()` call, which works without a beta header on SDK 0.43.0 or later. The request fails if the referenced file has expired.